Stopping after the first response can leave a project-name lookup incomplete, because both lookup endpoints in the Claude Enterprise Analytics API return results in pages. The SDK and the `ant` CLI can fetch the remaining pages, and a hand-written client loops by itself. For Get Chat Project Usage and Get Project Usage, the loop copies `next_page` into `page` and ends once `next_page` is `null`. That stop signal differs from the Usage and Cost Analytics API cost report, where paging ends when `has_more` is `false`.